Owner and Primary Owner are the organization roles in Claude for Government that give a member access to the organization admin portal, where an organization's people, seats and settings are managed. The standard User role does not grant that access. A member holding the User role who tries to reach the portal is redirected to their personal account page instead.